**claude-plugins-official** (`anthropics/claude-plugins-official`) is the GitHub repository where Anthropic develops its plugins for Claude Code, the agentic coding tool that runs in the terminal. Plugins are extensions that add custom slash commands, specialized agents, hooks and MCP servers to Claude Code. The repository is also the destination for contributions: the plugins README in `anthropics/claude-code` says that new plugins belong in claude-plugins-official.